**Will updating within the same major version move me to a newer Claude API version?**

*I maintain a service on a 2.x release of the Anthropic Java SDK and want API version `2026-10-21`. Is taking the latest 2.x enough?*

No, it takes a major upgrade. Each request to the Claude API uses an API version, and the Anthropic Java SDK ties that version to its own major version: your requests use whichever API version was current when your SDK's major version was released. Moving to a newer API version therefore means upgrading to a new major SDK version. Version 3.0.0 was the first to use `2026-10-21`, so a 2.x release won't get you there. The guide "Migrating to API version 2026-10-21" explains how to upgrade.